A cover letter writing app gives free users five drafts a day and subscribers unlimited drafts. Its developer hoped the credential each phone receives for Claude would reveal who is using it, so that the quota could hang off it.

The app authenticates with `.appAttest` in Claude for Foundation Models, the beta Swift package for Apple's Foundation Models framework on the OS 27 betas. App Attest, Apple's service for proving an app is a genuine build, identifies the app and says nothing about the person holding the phone. The access tokens Anthropic issues therefore carry no end-user identity, and per-user logic such as draft counts and subscription checks has to be handled in the app.

The tokens are narrow in other ways too. Each is scoped to the developer's workspace, expires after 1 hour, and permits just two operations: sending messages and counting tokens. The package renews them automatically.